A wine-cellar inventory app written in Python lets Claude add bottles through a tool on the Claude API, meaning a function that the app defines and Claude calls with JSON input. The developer stores each serialized input as a key to spot duplicate entries. After she tries a second model version, a bottle labeled "Côtes du Rhône 50/50 blend" appears twice.

The likely reason is escaping. Claude model versions differ in how they escape Unicode characters and forward slashes in tool inputs. JSON permits `ô` to be written as `\u00f4` and `/` as `\/`, so one value can have several spellings as text. Parsing removes the difference:

```python
import json

a = '{"label": "C\\u00f4tes 50\\/50"}'
b = '{"label": "Côtes 50/50"}'

a == b                          # False
json.loads(a) == json.loads(b)  # True
```

Her duplicate check should work on the parsed values and leave the raw text alone.